Gateway tokens in Claude for Excel, PowerPoint, Word and Outlook can renew mid-session without the user doing anything. Roughly five minutes ahead of the declared expiry, the add-in fetches a token again and puts it to use in the running session. This happens when the add-in's LLM gateway configuration is delivered by a bootstrap endpoint, and the expiry in question is the one stated in that endpoint's response.